Finding a plugin that suits your line of work doesn't have to be a search you do alone, because suggestions can come from the assistant itself. Someone who runs a small company, for instance, can add the small business plugin. Plugin support and plugin suggestions are both part of Claude Duet, the waitlisted research preview of Claude that Anthropic offers to Pro, Max, and Ultra users in five countries (Brazil, India, Indonesia, Japan, and the US).